**Message Batches refuses customer access tokens**

Message Batches is one example of a Claude API endpoint that doesn't take a customer's access token in Claude Platform linked billing (beta). A request that presents such a token there is refused with `403 permission_error`, and the response has no error code. Send it as your app's operator service account instead. An organization that Anthropic has limited to billing customers can't use Message Batches at all.